The HTTP helper in an old ferry-ticketing system asks for a URL and a list of header names and values. Its maintainer wants Claude to draft delay announcements and needs to know precisely what to type into those fields.

Raw HTTP requests to the Claude Messages API are addressed to `https://api.anthropic.com/v1/messages`. Three headers travel with them. `Content-Type: application/json` labels the body as JSON. `x-api-key` carries the API key, kept in the `ANTHROPIC_API_KEY` environment variable. `anthropic-version` has the value `2026-10-21`.

Trying the combination in cURL first gives the maintainer a reference to copy into the helper:

```bash
curl https://api.anthropic.com/v1/messages \
  -H "Content-Type: application/json" \
  -H "x-api-key: $ANTHROPIC_API_KEY" \
  -H "anthropic-version: 2026-10-21" \
  -d '{"model":"claude-opus-5-6","max_tokens":16000,"messages":[{"role":"user","content":"Announce a 20-minute delay to the 9:40 sailing."}]}'
```